**Naming the Plugin version to serve and pin**

To tell the Plugins API (Claude Enterprise only) which version of an organization-owned Plugin members should receive, you give an explicit version ID with the `pluginver_` prefix; passing `latest` as a shortcut does not work. That string belongs in the body parameter `served_version_id`. The Plugin itself is identified in the URL by its `plugin_`-prefixed ID, which fills `plugin_id` in `POST /v1/organizations/plugins/{plugin_id}`, the Update Plugin endpoint.